To look up which methods and paths exist in Zoom's Commerce product area, a developer can use an inventory generated from the `paths` object of Zoom's official API Hub OpenAPI document, found at https://developers.zoom.us/api-hub/commerce/methods/endpoints.json. That mirror ships with the partner-built Zoom plugin in the anthropics/knowledge-work-plugins repository on GitHub. It calls itself the authoritative list of Commerce endpoints, and its path within the plugin is `skills/rest-api/references/commerce.md`.